**Q: Highspot by Seismic plugin for Claude: how many tools, and what are they called?**

Seven. The Claude marketplace listing for Highspot by Seismic, at claude.com/marketplace/plugins/highspot, gives them in this order under the heading "Tools":

```
search_content
get_content_answer
get_deal_answer
lookup_deal
get_content_recommendations
get_item_content
generate_pitch
```

Going by the names alone, four include the word "content": `search_content`, `get_content_answer`, `get_content_recommendations` and `get_item_content`. Two include "deal": `get_deal_answer` and `lookup_deal`. The remaining one is `generate_pitch`, the last in the list. The plugin that offers these seven tools is aimed at sellers, and its listing describes it as a way to search for content, get answers, see analytics and take action with personalized guidance.